The cold-start-interview skill in Anthropic's ip-legal plugin (claude-for-legal repository) narrows the later parts of its setup interview according to the IP areas the user picked. Part 5, escalation, asks only about finding types those areas produce: clearance only if trademark, FTO (freedom to operate) only if patent, and OSS only if open source. Part 6, brand protection, is skipped when trademark is not among the areas. For invention intake, if added, the "patent filing strategy" field of the practice profile is skipped when patents are absent.